**Q: We start some Claude Managed Agents sessions from a deployment and others straight from an agent ID. Looking at a session object, how do I tell which kind I have?**

Check `deployment_id`, a top-level field of the session object alongside `vault_ids` and `usage`. When the session was created from a deployment reference, it holds that deployment's ID as a string. In every other case it is null.

```json
"deployment_id": null
```

The field's type is `optional string or null`, so a careful client handles three cases: a string, an explicit null, and a response in which the key is missing. A string value is what identifies a session created from a deployment. The Sessions API is in beta and is called with `anthropic-beta: managed-agents-2026-04-01`.